**Starting CAM calls from the Design workspace**

Even machining work in Fusion begins with the Design workspace active when it goes through the Claude for Manufacturing plugin, and the script itself moves to Manufacture. The plugin's CAD adapter reference gives the reason: having CAM as the active product crashes the connector's wrapper. Recovery needs a human, because workspace sync stays broken after the crash until someone clicks a workspace tab in Fusion.